A value like `completion_promise: "All tests passing and build successful"` arrives in a bash hook wrapped in double quotes, and `sed 's/^"\(.*\)"$/\1/'` removes them. That quote-stripping step is appended, for string fields, to a basic lookup that matches the field's line and cuts off its key:

```bash
echo "$FRONTMATTER" | grep '^agent_name:' | sed 's/agent_name: *//'
```

Here `$FRONTMATTER` contains the YAML block of a `.local.md` settings file. The hook scripts of the multi-agent-swarm and ralph-loop Claude Code plugins both read their fields this way.